**Q: I used `color-border-disabled` in my MCP App for Claude, so I figured `color-ring-disabled` exists too. Do the ring colors mirror the border ones?**

They don't. Among the color tokens (CSS custom properties) that an MCP App receives from the host client, the ring family is the smaller one. It has seven members: `color-ring-primary`, `color-ring-secondary`, `color-ring-inverse`, `color-ring-info`, `color-ring-danger`, `color-ring-success`, and `color-ring-warning`. Background, text, and border tokens each have ten variants, and the three that rings lack are tertiary, ghost, and disabled. So `color-ring-disabled`, `color-ring-ghost`, and `color-ring-tertiary` aren't among the tokens. The ring tokens that do exist adapt to light and dark mode like the rest: `color-ring-primary` is `#141413 (70%)` in light mode and `#FAF9F5 (70%)` in dark mode.